A hard-coded Deployment name in a telecom reseller's shutdown script worries the engineer who maintains its plan-recommendation agents. She would rather look the name up on upgrade night than trust an old guess.

Self-hosted Claude Managed Agents labels its server on Kubernetes with `anthropic.com/role=server`, so a query finds the name:

```bash
server=$(kubectl -n cma-server get deployment -l anthropic.com/role=server -o jsonpath='{.items[*].metadata.name}')
echo "$server"
```

Empty output is a signal to check that `kubectl` points to the right cluster.

The variable is used in the last stopping step. Only after the dispatcher, which manages sandboxes, and the sandbox pods are stopped does she stop the servers and wait up to 90 seconds for their pods to be deleted:

```bash
kubectl -n cma-server scale deployment/$server --replicas=0
kubectl -n cma-server wait --for=delete pod -l anthropic.com/role=server --timeout=90s
```